On Thursday, an offensive security firm promoted two managers to organization admin in Claude Console. Soon afterward, testers in every project found that their advanced Claude access had stopped, including testers whose workspaces nobody had touched.

A likely cause is the seat limit in Anthropic's Cyber Verification Program (CVP). For Red Team Access and Specialized Access, the two offensive-testing tiers, Claude Console shows how many seats the organization is using, and every organization admin counts as a seat. Two new admins can push the total past the tier's limit.

The consequence is organization-wide: going over the limit makes every workspace lose CVP access until the count is back within it. The firm should check the seat count in the Console and bring it down to the limit, counting admins along with the users added to CVP workspaces.